**How can I spot, from the stream alone, that a server-side fallback switched models?**

*We stream Messages API responses and want to mark the point where another Claude model took over.*

Look for a `fallback` content block. A server-side fallback places one at each model boundary in the stream. The block arrives whole: you see its `content_block_start` and `content_block_stop` events, with no `content_block_delta` events between them. One more trace appears if the request sends the `thinking-binding-controls-2026-08-01` beta header. Under that header, the `Message` object in `message_start` carries an `input_transformations` array, and after a mid-stream fallback the final `message_delta` event carries that array again, this time with the entries of the serving model.